The Datadog connector for Claude has two tools for RUM events, `search_datadog_rum_events` and `aggregate_rum_events`. It also lists a tool called `submit_mcp_feedback`. These three are the final entries in the 24-tool list on the connector's Claude marketplace page, which presents the integration as a way to debug and resolve issues using Datadog telemetry.